Work in a Claude Managed Agents session can remain open after an error event, so a Go consumer should stay on the stream when one arrives. The handler only needs to surface the description, found at `event.Error.Message` on `anthropic.BetaManagedAgentsSessionErrorEvent` in the Go SDK's beta API. In the example, the error case has no exit, unlike the terminated case beside it.

```go
events:
for stream.Next() {
    current := stream.Current()
    switch event := current.AsAny().(type) {
    case anthropic.BetaManagedAgentsSessionErrorEvent:
        fmt.Println("error:", event.Error.Message)
    case anthropic.BetaManagedAgentsSessionStatusTerminatedEvent:
        break events
    }
}
```